Shift-tab is the key combination that cycles Claude Code through its everyday permission modes: manual, accept edits, plan, and auto. Permission modes control what Claude may run without asking. With this shortcut there is no need to memorize a separate command for each mode. The status bar at the bottom always displays the mode currently in effect.